# How Claude for Outlook reaches a mailbox

Claude for Outlook is an add-in that brings Claude into the Outlook inbox and calendar. It reaches mail through two channels. The email or event that is currently open is read through Office.js. Work that spans the whole mailbox or calendar goes through Microsoft Graph, including retrieving a thread, searching, looking up free/busy times, and moving or flagging messages. Every Graph call runs in the browser. The Graph access token stays in the browser's MSAL cache, and Anthropic never receives it.

This access does not include sending. The add-in does not request the `Mail.Send` permission, so a reply or invite that Claude writes appears unsent in Outlook's compose or appointment form, and the user clicks Send. Connectors are a separate route: one such as Microsoft 365 is able to send mail, messages, or invites.

## Reading limits

Reading is measured in steps. A step is one piece of code that Claude runs, and one request may need several of them. By default, Claude asks for approval before it uses the add-in's own access for either of these:

- Searching email by keyword or date.
- Listing more than 25 emails from folders within a single step.

Below that line, no approval is needed. In each step, Claude may list up to 25 emails from folders, for instance the newest ones in a folder or those from one sender, and it may open emails it has already found. Because the limit applies per step, a request with several steps can read more than 25 emails in total without a prompt. Emails that the user selects in Outlook and the open conversation are also readable without asking, and they are not counted toward the 25.